The `/research` slash command in the research-agent demo of Anthropic's claude-agent-sdk-demos repository lays out a research strategy in five numbered steps:

1. Break Down the Topic
2. Parallel Research
3. Source Quality
4. Output Requirements
5. Synthesis

After the fifth step, the command file adds a separate list headed Quality Standards. The five steps sit under the heading Research Strategy in `research-agent/.claude/commands/research.md`.